"Cooking with Claude: Building an SRE Incident Response Agent," a webinar from Anthropic, teaches how to gate a destructive action behind human approval. In its build, which uses Claude Managed Agents for SRE (site reliability engineering) incident response, custom tools let the agent open a pull request (PR) and hold that action behind a human's final call.